Only eight settings can differ per user through extension attributes when the Claude Office add-in runs on Anthropic's Entra app, the app used whenever `graph_client_id` is left unset. They come in four pairs: Google OAuth client ID and secret, GCP project and region, Bedrock role and region, and gateway URL and token. A per-user value outside that list has to come from a bootstrap endpoint. As for lookup order, the add-in consults a user's extension attributes before it falls back to the manifest's parameters.